**Is Claude's image input still experimental on cloud platforms?**

*A colleague told me vision is only production-ready on Anthropic's own API and is a preview everywhere else. We haven't picked a cloud yet, so I'd like to check.*

Your colleague is mistaken. Vision, Claude's ability to analyze images, has stable status on all of these platforms:

- Claude API
- Amazon Bedrock
- Amazon Bedrock (bedrock-runtime)
- Claude Platform on AWS
- Claude Models on Google Cloud (Anthropic managed)
- Claude Models on Google Cloud (Google managed)
- Microsoft Foundry

What differs is the restrictions. Both Bedrock options and the Google managed offering take only base64-encoded images and allow a lower request size, so weigh that when you choose.